**Sandbox images, workers and in-flight commands**

The release's sandbox images for self-hosted Claude Managed Agents usually end running commands at once when an agent is paused, or within about 30 seconds if the worker still responds. Other workers can carry those commands to completion. Queued work is also exposed: while the agent is `pausing`, any worker can start a queued command or file write, including one that the session history marks as interrupted. Stop the sandbox, then check whether the last tool calls took effect.